A student wants to see how rule-based moderation behaves before spending anything on API calls.

The engine from the Claude Cookbook guide "Content policy enforcement with Claude" calls no model, so she can run it in Python on hand-written rules. `when` is the violation and `scope` limits where a rule applies. The guide's synthetic demo:

```python
from engine import evaluate

demo_rules = [
    {"id": "bonus_cap_flag",
     "policy_text": "Sign-up bonuses over $1000 are flagged for review.",
     "action": "flag",
     "when": {"field": "bonus_amount_usd", "op": "gt", "value": 1000}},
    {"id": "nj_bonus_cap_block",
     "policy_text": "In New Jersey, sign-up bonuses over $1000 are blocked.",
     "action": "block",
     "scope": {"field": "state", "op": "eq", "value": "NJ"},
     "when": {"field": "bonus_amount_usd", "op": "gt", "value": 1000}},
]
fields = {"bonus_amount_usd": 1500}
print(evaluate(demo_rules, fields, {"state": "CA"}).explain())
print(evaluate(demo_rules, fields, {"state": "NJ"}).explain())
print(evaluate(demo_rules, {"bonus_amount_usd": None}, {"state": "NJ"}).explain())
```

California gives FLAG, with the second rule out of scope. New Jersey gives BLOCK because the scoped block rule applies. The `None` bonus gives NEEDS_REVIEW, since neither rule can be determined.